**Console vs. Enterprise on the Compliance API: what's shared, what isn't?**

The Activity Feed is the shared part. Claude Enterprise customers and Claude Console customers both get programmatic access to this feed of their organization's activity events.

These areas are covered for Claude Enterprise organizations:

- The directory of users, roles, and groups across every linked organization.
- The effective settings in force for each organization.
- The underlying chats, files, and projects in claude.ai organizations.
- Sessions in Cowork, Claude Code, Claude Science, Claude for Microsoft 365, the Claude add-ins for Google Docs, Google Sheets, and Google Slides, Claude in Chrome, Claude Tag, and the new projects experience.

Within either plan, the type and scopes of your credential still determine what a given request can reach.